**Troubleshooting `mcpdo` commands**

These entries cover `mcpdo`, the experimental client in `@modelcontextprotocol/inspector` that keeps named connections to Model Context Protocol (MCP) servers open.

**A command seems to hang.** Each connection handles one call at a time, so a command from another shell waits in a queue behind the call in flight. Other connections are unaffected by a long call.

**New calls are refused.** A call on that connection may be parked on an elicitation, meaning that the server asked a question and is waiting. Until it is answered, new calls on that connection are refused.

**`@` does not work for a URL connection.** The `@name` form allows only letters, digits, `_`, `.` and `-`, so a connection named after a URL must be addressed with `--conn` (short for `--connection`):

```bash
mcpdo --conn https://example.com/mcp tools/list
```

**`tools/call` reports a usage error that names a key.** Values given as `key:=value` or `--tool-arg key=value` follow the tool's input schema. For `number`, `integer`, `boolean`, `object` and `array` properties the text is JSON-parsed, and it must parse to the declared type. String properties receive the text exactly as typed, so `zip:=10001` arrives as `"10001"`.

**The HTTP session expired or the stdio child exited.** Run your next command as usual. `mcpdo` re-dials a dropped transport transparently, using the stored credentials.

**The error is `auth_required`.** This is the only case that needs you to run `mcpdo connect` again.